**Q: Can a deployment's opening message be more than a string? Also, what's this `redacted` thing?**

It's always more than a string. In the Claude API's Managed Agents beta, a `user.message` event in the `initial_events` of `POST /v1/deployments` sends a user message to the session, and its `content` is an array of blocks. Four block types exist: `text`, `image`, `document` and `redacted`. Even plain words go inside a `text` block:

```json
{
  "type": "user.message",
  "content": [
    { "type": "text", "text": "Summarize the open issues." }
  ]
}
```

A `redacted` block, written `{"type": "redacted"}`, is a placeholder that stands for content withheld by Anthropic model policy.